**Designing a record of retired keys**

Farid keeps a spreadsheet of every Claude API key his nonprofit has retired, filled in by hand. He wants to fill it automatically from the reply his shutdown script receives and needs to know which columns are available.

His script calls Revoke API Key, `POST /v1/organizations/api_keys/{api_key_id}/revoke`, a beta organization endpoint of the Claude API that turns a key off for good. The example 200 response is an API key object with these eleven fields:

- `id`
- `created_at`
- `created_by`
- `expires_at`
- `key_type`
- `name`
- `partial_key_hint`
- `principal`
- `scope`
- `status`
- `type`, set to `"api_key"`

Farid maps `id`, `name`, `created_at` and `expires_at` straight to columns. In that example, `created_by`, `principal` and `scope` are nested objects, so he flattens them before writing each row.